A comic-book publisher launches a lettering helper, then a catalog writer, then a short-lived convention chatbot. The engineer in charge wants a separate, clearly named home for each tool's files and batches, and a way to shelve the chatbot's space afterward.

Workspaces do this in Claude Models on Google Cloud (Anthropic managed), the Claude API reached through a Google Cloud project. Setup creates an Anthropic organization containing a single workspace, called the Default Workspace. To add more, the engineer opens the Claude Console and goes to **Settings > Workspaces**.

That same page handles renaming and archiving, for any workspace except the Default Workspace. The chatbot therefore gets a newly created workspace, since that one can be archived when the convention ends. The Default Workspace keeps its name and can't be archived. Each workspace has its own ID, starting with `wrkspc_`.